**`allowed_domains` and `blocked_domains`: same names, two products**

`allowed_domains` and `blocked_domains` are fields shared by the Messages API and Claude Managed Agents for limiting the `web_search` and `web_fetch` tools. Their placement depends on the product. A Messages API caller puts the field on the `web_search` or `web_fetch` tool in the request. In Managed Agents (beta header `managed-agents-2026-04-01`), the field goes on the agent toolset, and neither list may contain more than 64 domains.